# How to review a first-time contributor's pull request with Claude Code Action

Claude Code Action is a GitHub action that runs Claude Code on pull requests and issues. Its solutions guide, `docs/solutions.md` in `anthropics/claude-code-action`, includes a workflow called "Review PRs from External Contributors", which applies stricter review criteria to external or new contributors.

**Read the warning first.** As written, this workflow doesn't run Claude on pull requests from forks, and forks are where first-time contributors' pull requests come from. The guide says to read the action's Security documentation before allowing them.

**1. Set the trigger and the gate.** The workflow listens for opened and updated pull requests, and an `if:` condition limits the job to one type of author.

```yaml
on:
  pull_request:
    types: [opened, synchronize]

jobs:
  external-review:
    if: github.event.pull_request.author_association == 'FIRST_TIME_CONTRIBUTOR'
```

**2. Identify the pull request and its author.** The prompt begins with three context lines, and the third gives Claude the contributor's username.

```yaml
prompt: |
  REPO: ${{ github.repository }}
  PR NUMBER: ${{ github.event.pull_request.number }}
  CONTRIBUTOR: ${{ github.event.pull_request.user.login }}
```

**3. State what to review.** The rest of the example prompt requests a comprehensive review of compliance with project coding standards, unit and integration test coverage, documentation for new features, potential breaking changes and license header requirements. It tells Claude to be welcoming but thorough and to use inline comments for code-specific feedback.

**4. Allow the tools.** The `claude_args` input permits the inline comment tool and two `gh pr` commands.

```yaml
claude_args: |
  --allowedTools "mcp__github_inline_comment__create_inline_comment,Bash(gh pr comment:*),Bash(gh pr view:*)"
```

The expected output, according to the guide, is a detailed review that helps new contributors understand project standards.